**Q: My chat app starts with a hard planning question and then gets easy follow-ups. Can I make Claude work less hard on the later turns without losing my prompt cache?**

Yes. The Claude API has a beta feature for this called per-message effort. You put a system message into the conversation that carries a new effort level, and that level applies to later turns. The top-level effort value of the request stays as it was, so the cached prefix of the prompt still matches and you keep the prompt cache.

In your case, you could leave the request at `high` for the planning question and then add a system message that sets `low` for the follow-ups. The feature needs the `mid-conversation-output-config-2026-07-01` beta header and a supported model, such as Claude Opus 5.6.